**Q: New to the Claude C# SDK here. What do I actually write to add the memory tool to a request?**

Wrap a `MemoryTool20250818` instance in a `ToolUnion` and put it in the `Tools` list. The memory tool is non-beta, so the call is the ordinary `client.Messages.Create`, with types from `Anthropic.Models.Messages`:

```csharp
using Anthropic;
using Anthropic.Models.Messages;

AnthropicClient client = new();

var message = await client.Messages.Create(new MessageCreateParams
{
    Model = "claude-opus-5-6",
    MaxTokens = 1024,
    Tools = [new ToolUnion(new MemoryTool20250818())],
    Messages = [ new UserMessageParam { Content = "Hello, Claude" } ],
});
```

The line that adds the memory tool is `Tools = [new ToolUnion(new MemoryTool20250818())]`. Everything else is a standard message request, and you don't need `client.Beta.Messages.*` for it.